**`client.organization.plugins.retrieve` in the Python SDK**

`client.organization.plugins.retrieve` takes a plugin ID and returns that one plugin from a Claude Enterprise organization. It is the Python SDK call for `GET /v1/organizations/plugins/{plugin_id}` in the Plugins API. Authenticate with an Enterprise Admin API key that carries the `read:plugins` scope. The Plugins API is offered to Claude Enterprise organizations only. Claude Console organizations and organizations with HIPAA readiness enabled cannot use it.

```python
client = anthropic.Anthropic()

plugin = client.organization.plugins.retrieve("plugin_01Hq3vX8kZcN2mB7pR4tY9wL")

print(f"id: {plugin.id}")
print(f"name: {plugin.name}")
```